**Q: So I've got a spreadsheet full of numeric columns, and I want to see how the values spread out and whether the columns move together. What does the data-visualization skill in Anthropic's Data Analyst plugin suggest?**

**A:** Those are two relationships in the chart guide of this skill from anthropics/knowledge-work-plugins. Spread is a distribution, and the best chart is a histogram. Box plots are the alternative for comparing groups, and violin plots and strip plots are also listed.

Columns moving together is correlation. With two variables, the skill recommends a scatter plot, or a bubble chart, which adds a third variable as size. With many variables, it recommends a heatmap of the correlation matrix, with a pair plot as the alternative.